**Checking my notes: a disabled `anthropic_beta_telemetry_destination` has four possible reason fields, correct?**

Correct. For this resource, the OpenTelemetry destination in the public beta Anthropic Terraform provider, `state.disabled.reason` holds four nested attributes, each of them read-only:

- `caller`
- `invalid_address`
- `redirect`
- `sustained_failure`

Their full paths follow the nesting of the schema, such as `state.disabled.reason.caller` and `state.disabled.reason.sustained_failure`. The parent attribute, `state.disabled.reason`, says whether a caller or the API disabled the destination and, when it was the API, the cause. None of the four lists further attributes of its own in the schema. For a message about the most recent failed delivery, read the separate attribute `delivery_health.traces.last_error`, which is `null` if no delivery has failed yet.